How often do other teams need dedicated engineering support to prototype and test? Anthropic's guide to scaling agentic coding tracks that as cross-functional efficiency. How fast do new hires become meaningfully productive? The guide measures that as onboarding duration, noting that shorter ramps reduce training costs. A survey asking engineers how their time splits between repetitive and creative work gives the third indicator, developer satisfaction, which the guide ties to retention and productivity.